The missing `memory_store.updated` type in Claude Managed Agents webhooks is a deliberate choice. A memory store announces its creation, archival and deletion by webhook, but there is no event for updates, and neither individual memories nor memory versions emit anything. An application that needs per-memory change tracking polls the memory-versions endpoints instead of subscribing an endpoint to a notification.